**My instructions to Claude are already detailed. Do sample outputs in the prompt actually add anything?**

They add three things, according to a reference answer in the evaluation set of the Claude Cookbook's Retrieval Augmented Generation guide, published July 2, 2024, whose recorded run used Claude 3 Haiku and Claude 3.5 Sonnet. Examples in a prompt reduce misinterpretation of your instructions. They enforce a consistent structure and style. They also guide Claude toward the output you want. Suppose you ask Claude for short product summaries and the layout varies from one reply to the next. Adding sample summaries in the layout you prefer addresses structure and style directly, and it shows what "short" means to you, which leaves less room for the instruction to be misread.